**Q: My deploy role on Claude Platform on AWS can already update webhooks. Will it be able to regenerate a webhook's signing secret too?**

Not with `UpdateWebhook` alone. `POST /v1/webhooks/{id}/regenerate_signing_secret` has its own IAM action, `aws-external-anthropic:RotateWebhookSecret`. The route says "regenerate" while the action says "rotate", which makes the name easy to miss.

The remaining Managed Agents webhook routes map like this:

| Route | IAM action |
| --- | --- |
| `GET /v1/webhooks` | `ListWebhooks` |
| `GET /v1/webhooks/{id}` | `GetWebhook` |
| `POST /v1/webhooks` | `CreateWebhook` |
| `POST /v1/webhooks/{id}` | `UpdateWebhook` |
| `DELETE /v1/webhooks/{id}` | `DeleteWebhook` |